Every quarter, the founder of a survey-analysis app totals each client's Claude usage in a spreadsheet and re-invoices it. Several clients already have a Claude organization and would rather see the charge there.

Linked billing, launched in beta on November 17, 2026, let an app's customers pay for its Claude usage through their own Claude organization. The setup has three parts:

1. The customer links their organization.
2. The app sends the `user-profiles-billing-2026-10-01` beta header.
3. The app sets `billing_policy` on each `/v1/messages` or `/v1/chat/completions` request to choose who pays.

The payer is chosen request by request. Linked billing works for customers whose organization pays Anthropic directly for API usage, so the founder keeps invoicing clients who pay another way. Linked customers can cap the app's spend or unlink it in the Claude Console.